**A place of your own that a colleague can still inherit**

An operations coordinator keeps his vendor follow-ups in a direct message with Claude. He is going on leave, and his backup can't see any of it.

With Claude Tag, Claude's presence in Slack, he can create a Slack channel that contains only himself and Claude. It works the same way a team channel does: Claude uses the channel's connections, which are the tools an admin sets for it, the channel memory is what he builds over time, and the organization is billed rather than his seat. The work is visible to him plus anyone he invites.

A channel like this suits one person's questions, digests and follow-ups, kept where a teammate can pick them up. Before leaving, he invites his backup into the channel. His own claude.ai connectors are what a one-to-one DM uses; the channel relies on its admin-set connections instead.